# When a Score Gap Between Claude Configurations Is Not a Gap

Repeated runs of one model configuration produce different scores, so a small difference between two configurations can be noise. A 95% interval that stretches from "lower" to "higher" includes zero, and such a result does not establish a winner. Three of Anthropic's measurements show why this matters for spending on Claude Platform.

The first two come from an internal defect-search benchmark on Claude Managed Agents, scored by mean F1 over ten runs. Claude Fable 5.1 alone at `high` effort scored 0.847 for $716 USD per run, and Claude Opus 5.5 alone at `high` scored 0.850 for $236 USD. The difference was 0.3 points against Claude Fable 5.1, with an interval from 1.5 lower to 1.0 higher. The larger bill bought no measurable lead.

Orchestrators, the models that delegate parts of a job to subagents, gave a similar picture. Over Claude Sonnet 5.5 subagents, Claude Opus 5.5 scored 0.831 for $139 USD. Claude Fable 5.2, run before its release, scored 0.833 for $165 USD (1.3 points lower to 1.7 higher), and Claude Fable 5.1 scored 0.825 for $172 USD (1.9 lower to 0.6 higher). With scores indistinguishable, price separates them, and Claude Opus 5.5 was the least expensive.

The third case involves the advisor tool, through which an executor model doing the task can consult a second model. On GPQA Diamond on October 7, 2026, Claude Haiku 5.5 and Claude Sonnet 5.5 scored 0.5 and 1.0 points higher with a Claude Opus 5.5 advisor than alone. Both gains were within run-to-run noise. No prompt asked for consultations, and neither executor called the advisor on any question.